Hoping to shrink what a background worker can see, the developer of a wedding-seating planner swaps one AWS-provided policy for another, then for a third. The worker's view barely changes.

The reason is that three managed IAM policies for Claude Platform on AWS share the same read wildcards, `Get*` and `List*`: `AnthropicReadOnlyAccess`, `AnthropicInferenceAccess` and `AnthropicLimitedAccess`. Under any of them, a principal (the IAM identity making the request) can read every API resource, with those under Safety Cases as the one exception. Reads are narrowed by replacing the managed policy with a custom one that lists just the needed actions. For a SigV4-signing worker that only looks up models:

```json
{
  "Version": "2012-10-17",
  "Statement": [
    {
      "Effect": "Allow",
      "Action": [
        "aws-external-anthropic:GetModel",
        "aws-external-anthropic:ListModels"
      ],
      "Resource": "arn:aws:aws-external-anthropic:us-west-2:123456789012:workspace/wrkspc_01AbCdEf23GhIj"
    }
  ]
}
```